A fresh context window knows only what the summary tells it. To avoid repeating work, it needs the difficulties met and their handling, the approaches raised, tried, or set aside with reasons, and the exact requests, decisions, preferences, constraints, and boundaries. It also needs the current state, whatever is still open, promised, or expected, and verbatim names, numbers, dates, wording, and links. Those six categories, returned within `<summary></summary>` tags, are what Anthropic's instruction for client-side compaction asks Claude Fable 5.1 to preserve.